**`client.organization.rbacRoles` in the Anthropic TypeScript SDK**

`client.organization.rbacRoles` is the Anthropic TypeScript SDK resource for reading an organization's RBAC (role-based access control) roles. It has two methods. `retrieve(rbacRoleID)` sends GET /v1/organizations/rbac_roles/{rbac_role_id} and returns one `RBACRole`. `list({ ...params })` sends GET /v1/organizations/rbac_roles and returns an `RBACRolesPageCursor`. The SDK lists no create, update or delete methods for RBAC roles.

```ts
// client is the SDK client instance
const role = await client.organization.rbacRoles.retrieve(rbacRoleID); // RBACRole
const roles = await client.organization.rbacRoles.list({ ...params }); // RBACRolesPageCursor
```